**Enterprise Admin Console delivery model**

The Enterprise Admin Console is one of three ways to deliver the configuration for Claude Desktop on third-party (3P), which is Claude Desktop with a managed configuration for third-party inference. Anthropic hosts the console, administrators edit settings there in a browser, and the settings live there. Devices receive only the app. When a user signs in with their work account, the app downloads that user's configuration. Values that differ between users come from permission policies defined per group of users.